**Q: I have tens of thousands of product descriptions to run through Claude, and nobody is waiting on the results in real time. Is there a cheaper way than sending each one as a normal API call?**

A: Yes, use the Message Batches API, which is part of the Claude API. It processes large volumes of Claude requests asynchronously, meaning that you submit the requests as a batch and the results don't come back immediately as in a live call. Batching brings a 50% cost reduction, so it suits a job like yours, where volume is high and nobody needs an instant reply. The Claude Cookbook at platform.claude.com/cookbook covers it in "Batch processing with Message Batches API", a recipe by Alex Albert from October 2024.